**Q: I assumed an Agent Skill is only a single text file. My workflow needs a helper script and a report template. Am I out of luck?**

No, an Agent Skill is a folder, and it can bundle more than the required `SKILL.md`:

```
my-skill/
├── SKILL.md          # Required: metadata + instructions
├── scripts/          # Optional: executable code
├── references/       # Optional: documentation
├── assets/           # Optional: templates, resources
└── ...               # Any additional files or directories
```

Your helper script fits in `scripts/`, which is for executable code, and the report template fits in `assets/`, which is for templates and resources. Documentation goes in `references/`. All three directories are optional, and the folder may also hold any additional files or directories.